Keeping AI-generated code consistent with an organization's system is the outcome one Claude marketplace listing promises for design and front-end work. By that listing's account, Claude pulls in the organization's standards, components and tokens automatically during such work, once the user has connected the product and signed in. The product is Tseha (Tseha.io), whose access is read-only and whose scope is set per project.